**`projects.tags.update` with a `null` value**

`projects.tags.update` removes a project tag from a claude.ai project when a tag key is given `null`, written `None` in the Python SDK. The response lists the tags that remain. Two cautions apply in this beta Admin API feature for Claude Enterprise. Usage that occurs while the tag is gone stays untagged in reports, even after it's set again. If the tag key or the value is archived, the tag can't be put back.

```python
import anthropic

client = anthropic.Anthropic()

client.beta.organization.apps.projects.tags.update(
    "claude_proj_01KGp4eZNug9ri4kE35RSppq",
    tags={"team": None},
)
```